**Claude on Google Cloud: two offerings with similar names**

Google Cloud customers encounter two ways of using Claude that differ only by a parenthesis. Claude Models on Google Cloud (Anthropic managed) is run by Anthropic and billed through a marketplace, like Claude Platform on AWS and Claude in Microsoft Foundry. Claude Models on Google Cloud (Google managed) is run by the partner, and the cloud provider sends the invoice, as it does on Amazon Bedrock. Official prices for the Google managed offering are published at cloud.google.com/vertex-ai/generative-ai/pricing#claude-models, and Bedrock's are at aws.amazon.com/bedrock/pricing/.

On the Google managed offering, the endpoint type affects the price. Beginning with Claude Sonnet 4.5, Claude Haiku 4.5, and Claude Opus 4.5, there are global endpoints and multi-region endpoints. A multi-region endpoint routes requests dynamically within a geographic area. A third type, the regional endpoint, is offered for Claude Sonnet 4.6 and earlier models, so a team that uses one should check availability before changing models. Both multi-region and regional endpoints cost 10 percent more than global endpoints.

That premium belongs to the partner-operated platforms. It covers regional and multi-region endpoints on Claude Models on Google Cloud (Google managed) and Amazon Bedrock, from the Claude 4.5 models onward. The first-party Claude API is arranged differently: it is global by default, and its data residency options carry their own pricing. When estimating a Google Cloud workload, establish three things in order: which of the two offerings is in use, which Claude model is called, and, for the Google managed offering, which endpoint type serves it.